A leftover Job is still sitting in the cluster after a failed install for a cinema chain's showtime agent, and the developer wants to learn what went wrong and try again cleanly.

On Helm, the setup component of MCP tunnels on Claude Platform (research preview) runs as a pre-install hook Job. When it fails, the Job is kept so it can be inspected. Its logs come first:

```bash
kubectl logs job/mcp-tunnel-setup -n mcp-tunnel
```

Helm does not manage hook resources, so the Job has to be deleted by hand before a retry. Cleanup takes two commands, one for the release and one for the Job:

```bash
helm uninstall mcp-tunnel -n mcp-tunnel
kubectl -n mcp-tunnel delete job mcp-tunnel-setup
```

After correcting whatever the logs revealed, such as an audience mismatch or a missing scope, the developer can reinstall the chart.